**Q: My MCP server's resources are static and it sends no notifications at all. I assumed I have to set `listChanged` and `subscribe` to something anyway, and that they come as a pair. True?**

Neither assumption holds. In the Model Context Protocol (MCP) 2026-07-28 specification, `listChanged` (notifications when the resource list changes) and `subscribe` (update notifications for specific resources) are optional features of the `resources` capability. A server may advertise either one independently, both together, or neither.

Since your server supports neither, it may omit both fields and declare an empty object:

```json
{
  "capabilities": {
    "resources": {}
  }
}
```

Keep the `resources` key itself, because any server that supports resources MUST declare that capability. If you later add one kind of notification, you can advertise that feature alone.